`--profile`, when used to sign in to the `ant` CLI for Claude Platform, makes the named profile the active profile. From then on, SDK clients and `ant` commands that don't name a profile use it, unless `ANTHROPIC_API_KEY` is set. This matters after an admin sign-in, for example to add an OpenTelemetry destination. The sign-in prints the name of the profile that was active before, and running `ant profile activate` with that name switches back.